Structured content is the JSON that a Model Context Protocol (MCP) tool returns next to its human-readable text. In the example weather server written in Rust with `rmcp`, the MCP SDK crate for Rust, both tools return it: `get_alerts` and `get_forecast` each send text and structured data together. The developer describes that data with ordinary Rust types, such as the one for a forecast period:

```rust
#[derive(Debug, Serialize, JsonSchema)]
pub struct Period {
    name: String,
    temperature: i32,
    temperature_unit: String,
    wind_speed: String,
    wind_direction: String,
    detailed_forecast: String,
}
```